**My agent's memory store keeps growing and a lot of it is outdated notes. How do I clear entries out before it becomes a problem?**

Prune them individually with `DELETE /v1/memory_stores/{memory_store_id}/memories/{memory_id}`. A Claude Managed Agents memory store (beta) is capped at 10,000 memories, and writes to new memories fail at the cap, so remove stale or redundant ones before the store fills. In Python:

```python
client.beta.memory_stores.memories.delete(
    mem.id,
    memory_store_id=store.id,
)
```

The CLI command is `ant beta:memory-stores:memories delete`. This call targets one memory, unlike `client.beta.memory_stores.delete()`, which removes the whole store. A deleted memory's versions, the immutable snapshots of its changes, aren't deleted along with it, so the audit trail still covers it.